An asset manager receives a workbook whose summary runs to three pages, whose tabs jump between topics and whose cells are boxed in heavy grid lines. She asks what a finished file should look like. The datapack-builder skill, found in the investment-banking plugin of Anthropic's financial-services GitHub repository, sets this out in two quality checks for its data packs, Excel workbooks prepared for investment committee review.

Step 5.3 confirms that all required tabs are present and properly sequenced, that the executive summary fits on one page, that the file flows logically from summary to detail, and that no data is missing. Step 5.4 reviews appearance: minimal borders used only for structure, sub-items indented by 2 spaces, proper single and double accounting underlines, and column widths that are neither too narrow nor too wide.